After years at a consultancy, a senior engineer notices that AI lets her finish work faster than her firm's schedules assume. She wonders whether anyone has started a business from that same observation.

Nicole Hedley did, according to Anthropic's case study on her company. An experienced engineer, she founded Headstart in December 2022 after recognizing that traditional development incentives and timelines didn't align with new AI capabilities. She saw an opportunity to radically accelerate software development using AI. Headstart helps companies implement AI effectively to speed up their development process, and it uses Claude in its own client work.

Hedley described how she began: "I started it by taking on projects I knew I could complete. And then all of a sudden, I could complete a lot more."